**Hey all, we're stuck on the Azure-hosted flavor of Foundry and want a Haiku or Sonnet model filling in web forms for us. Or is it Opus or nothing over there?**

Sonnet and Haiku are both options. Microsoft Foundry (hosted on Azure) lists seven models for the browser use tool through the Messages API, all from three families. The Sonnet models are Claude Sonnet 5.6, Claude Sonnet 5.5, and Claude Sonnet 5. Haiku is represented by Claude Haiku 5.5. The Opus models are Claude Opus 5.5, Claude Opus 5, and Claude Opus 4.8. No Claude Fable or Claude Mythos model is listed, and neither is Claude Opus 5.6. The tool is declared as `browser_toolset_20260801`, and your application runs the browser.